**What does Claude Desktop's automatic copy leave behind? I want a list of what to redo.**

When Claude Desktop on third-party (3P) automatically copies data from an earlier third-party configuration, these don't come along:

- connector sign-ins
- files attached to Code sessions
- **Always allow** choices
- app preferences, such as the model, per-tool permissions, and notifications

Version 20.12914.0 or later preserves two settings. Tools and connectors that you turned off remain off, and tools set to ask continue to ask. This doesn't hold for a connector that has a different name in your organization's configuration. Set up everything else that wasn't migrated again as you need it.